**Stay Awake (Zoom Meeting SDK for Web, Component View)**

Stay Awake is a feature of Component View in the Zoom Meeting SDK for Web, built on the browser's WakeLock API. It works on Chrome 116+, Edge 90+ and Safari 16.4+. The feature matrix in the browser support reference of the partner-built Zoom plugin for Claude marks it as unsupported on Firefox, iOS/iPadOS and Android. The same reference shows this check for WakeLock support:

```javascript
// Check WakeLock support (Stay Awake)
const hasWakeLock = 'wakeLock' in navigator;
```